**Which skill fields get wrapped in `anthropic.String`?**

*I wrote `SkillID: anthropic.String("pptx")` and `Version: "latest"` for an Agent Skill in Go. Something's off, and I can't tell which one.*

Both are reversed. In the Anthropic Go SDK, `SkillID` takes a plain string, and `Version` is the field that you wrap with `anthropic.String`. Skills are passed as a slice of type `[]anthropic.SkillParams`, and each entry sets three fields: `Type`, `SkillID` and `Version`.

```go
skills := []anthropic.SkillParams{
    {Type: anthropic.SkillParamsTypeAnthropic, SkillID: "pptx", Version: anthropic.String("latest")},
}
```

That entry selects Anthropic's `pptx` skill at version `"latest"`. Put the slice into `&anthropic.ContainerParams{Skills: skills}` under the `OfContainers` variant of the request's `Container`, and add a code execution tool to `Tools`, since skills need one.